**My MCP server takes its own `--config` flag, but when I start it through the MCP Inspector web UI, the Inspector seems to grab it. How do I get the flag through to my server?**

Put a bare `--` between the server command and the server's flags. The MCP Inspector's web client (the default) and its TUI client (`--tui`) pass everything after `--` to the target command as that command's own arguments:

```bash
mcp-inspector node build/index.js -- --config /etc/myserver.conf --verbose
```

Here `--config /etc/myserver.conf --verbose` reaches your server. Without the separator, `--config` is read as the Inspector's own flag, which opens a read-only session against a server config file. The CLI client (`--cli`) is an exception: it splits on `--` in the opposite direction, with the target first and Inspector options after.